**Subjective legal calls in the ip-legal takedown skill**

Copyright takedown work under the DMCA turns on questions that often have no certain answer. The `/ip-legal:takedown` skill, part of the ip-legal plugin in Anthropic's claude-for-legal repository, handles them by deferring to the practice profile, a configuration file that the plugin's cold-start interview writes for each practice. The relevant heading in that profile is `## Decision posture on subjective legal calls`.

Four uncertainties are named. It may be unclear whether a use is fair, whether the user's side is the rights holder, whether the work actually belongs to the user's side, or whether fair use defeats a claim that the user has received. In each case the skill tells Claude not to decide silently. Claude is to surface the factors and flag the question for attorney review.

Fair use gets particular attention. The skill calls it "the paradigmatic uncertain call," and it describes sending a takedown or a counter-notice on an assumption as "a one-way door." Claude therefore walks the four fair-use factors and flags them, and the decision on whether to proceed belongs to an attorney.

The same restraint applies on the receiving side. When the user triages an incoming takedown notice in `--respond` mode, the skill does not validate the sender's claim. It produces a structured read of the notice, and every authority in that read is flagged for verification by a subject-matter expert (SME).

Citations follow a matching rule. Claude is told not to invent them. Any cite that does appear carries a source tag and a flag for verification, and the skill rules out silent supplementing.